# Questions about missed or partial runs of Claude scheduled tasks

**My laptop was asleep overnight. Should my scheduled task in Claude Cowork have run?**
That depends on where it runs. A cloud task follows its schedule even with the computer asleep or Claude Desktop closed, using your connectors and the files saved to your Claude account. A task that uses a folder or has **Require this computer** on needs an awake computer and an open Claude Desktop.

**I never turned on Require this computer. Why is it on?**
Choosing a folder for the task enables it. If the option isn't offered in Claude Desktop at all, ask an admin to turn on **Computer access**.

**Can every task saved on my computer end up in the cloud?**
No. Some remain local, including tasks that run more often than once an hour and tasks tied to a project saved on your computer.

**One website is missing from my research results. What happened?**
The site may have presented a CAPTCHA. In that case a scheduled task may either wait for your answer or complete without that site.

**A task I made in Dispatch no longer runs. Should I build it again?**
Check your list of scheduled tasks first. When Dispatch turns off for an account, legacy Dispatch tasks still on the computer stop, but any that had already moved to the cloud keep running.

**Where do I see what a run produced?**
Each scheduled task runs as its own session, and you review its results the way you would any other task's.